**How to Enable and Monitor Auto in Claude Enterprise**

Auto is the model router for Claude Enterprise, released in beta on December 14, 2026. It selects among Claude Haiku 5.5, Sonnet 5.5, and Opus 5.5 in the unified Claude experience, which combines chat and Cowork. These steps are for admins.

1. **Check eligibility.** At the beta launch, Auto was not yet available for some organizations, including those that use zero data retention, a HIPAA-ready configuration, or customer-managed encryption keys. Members on Efficient mode don't have access to it.

2. **Review your existing limits.** Turning Auto on overrides any model and effort limits you have set for Haiku 5.5, Sonnet 5.5, and Opus 5.5 in the unified Claude experience. Members with Auto can therefore use all three models. The limits you have set for other models, including Fable, stay as they are.

3. **Choose the scope.** Auto is opt-in only, so nothing changes until an admin acts. You can turn it on for the whole organization or for custom roles. The Help Center explains how to turn it on.

4. **Tell members what to expect.** For everyone in scope, Auto becomes the default in the model picker. Each person can still switch to any other model available to them.

5. **Track the results.** A new page in Analytics reports how many members and chats use Auto and which models handle those chats. It also shows how usage and spend have changed since Auto was enabled.